A game developer is writing his first Claude Code mod, a plugin with JavaScript hooks. He wants a side panel for build notes, and he plans one large drawing function that begins with a chain of `if` checks to work out which part of the screen is being drawn.

Claude Code can do that sorting for him. Each place a mod can draw is a render site, and Claude Code fires the `ui.render` event each time it's about to draw one. To choose the site, he passes a filter, called a matcher, as the second argument to `on`. With `{ component: 'Pane' }`, the hook runs only for panes:

```javascript
export function register(on) {
  on('ui.render', { component: 'Pane' }, async ($, e, next) => {
    if (e.requestId !== 'build-notes') return next(e)
    const { Text } = $.ui.resolve(e)
    return Text({ children: ['Build notes'] })
  })
}
```

The remaining `requestId` check leaves other mods' panes alone.